**Beginner question: can I show Claude Sonnet 5 a photo of a gadget and ask about it, and how recent can the gadget be?**

You can send the photo. Claude Sonnet 5 accepts text and images as input, and its replies are text. As for recency, the date to remember is January 2026. That month is the model's training data cutoff, and it is also its reliable knowledge cutoff, meaning the date through which its knowledge is most extensive and reliable. The release date of June 30, 2026 is later, so don't use it as a guide to what the model knows. A gadget launched in spring 2026 falls after both cutoffs.